**`types` takes a list of event type strings**

`types` is an optional filter on the event-history listing in Claude Managed Agents (beta). Give it event type strings, which follow the `{domain}.{action}` naming convention, and only events of those types come back. With the Python SDK, this call limits the result to `agent.tool_use` and `agent.tool_result` events:

```python
events = client.beta.sessions.events.list(
    session.id,
    types=["agent.tool_use", "agent.tool_result"],
)
for event in events.data:
    print(f"[{event.type}] {event.processed_at}")
```